**Q: I just opened `examples/gateway/gcp/terraform/` in the anthropics/claude-code repo. Which file does what, and which one do I fill in with my own values?**

That directory holds the Terraform example for running Claude Gateway on Cloud Run, and its files divide the work this way:

- `versions.tf` pins the providers, google and random.
- `variables.tf` declares all inputs, with defaults that match those of the example's `setup.sh` script.
- `main.tf` defines the resources.
- `outputs.tf` exposes the service URL, the OAuth redirect URI, the service account and database info.
- `terraform.tfvars.example` is the template for your own values.

Your inputs go into a copy of the last one, named `terraform.tfvars`, which you then edit:

```bash
cp terraform.tfvars.example terraform.tfvars   # edit it
```